A ski resort concierge on Claude Sonnet 5.5, written in Python, should swap today's weather lookup for a five-day forecast once a guest books a week-long stay. Its developer goes looking for a top-level request parameter that switches tools.

With mid-conversation tool changes (beta) in the Claude API, the switch travels inside `messages[]`. The app appends a message with `"role": "system"` whose `content` holds a `tool_addition` or `tool_removal` block, and the block's `tool` field can name the tool through a `tool_reference`:

```python
{"role": "system", "content": [
    {"type": "tool_addition", "tool": {"type": "tool_reference", "name": "get_forecast"}},
]}

{"role": "system", "content": [
    {"type": "tool_removal", "tool": {"type": "tool_reference", "name": "get_weather"}},
]}
```

A system message with a `tool_removal` must sit immediately before an assistant message or be last in `messages`. A tool added by reference must already be declared in `tools[]`. The header is `inline-tools-2026-09-15` or `mid-conversation-tool-changes-2026-07-01` (the only one on Bedrock Mantle and Vertex), and the SDKs type these blocks on `client.beta.messages`.